# First-week runbook: bringing up axt-verify

Use this runbook just after Access Transparency is enabled and you start checking its transparency log (beta) with `axt-verify`, Anthropic's open-source verifier. The work is optional: Anthropic maintains the log whether or not anyone verifies it, and verification is how you check it yourself. An auditor with an API key that has the Activity Feed scope can follow the same steps on a sample of events you provide.

```bash
export ANTHROPIC_COMPLIANCE_ACCESS_KEY="<your Compliance Access Key>"
axt-verify --org 25f6429a-3293-49bf-afed-cb312911554b \
  --state /var/lib/axt-verify/25f6429a-3293-49bf-afed-cb312911554b.state \
  run
```

1. **Clear exit status `2` first.** It signals a usage or configuration error. Look for a missing or malformed flag, an unset `ANTHROPIC_COMPLIANCE_ACCESS_KEY`, a key rejected with `401` or `403` before any checkpoint (the log's signed statement of its contents) has verified, or a state file that is unreadable or belongs to another origin.
2. **Expect status `3` with `404` responses at the start.** The first recorded Access Transparency event creates the log, and every log endpoint answers `404` until then.
3. **Watch the Activity Feed.** If the `404` responses continue more than a few days after its first Access Transparency event, escalate. It makes no difference whether that event has a `transparency_log_leaf_index`.
4. **Rerun on any status `3`.** The run did not complete, but `run` has saved its verified progress to the state file. Causes include network errors, rate limiting or server errors that outlasted the retries, an unexpected response, and a state or `--save` file that could not be written. In `events FILE`, an index that no checkpoint covered within the wait also gives `3`.
5. **Tighten alerts after the first success.** From then on, escalate a status `3` that persists.